**Commerce Layer Metrics: Structure of the Core Tools**

Commerce Layer Metrics is a plugin in the Claude marketplace. It provides the Commerce Layer Metrics MCP server, and its marketplace page carries an "Add to Claude" button for adding it. The listing calls the server the Metrics Local MCP Server and describes it as a set of tools for interacting with the Commerce Layer Metrics API, which is documented at https://docs.commercelayer.io/metrics. According to the listing, the server lets users extract almost any kind of data from the order, return, or cart history of their organization.

Half of the 24 listed tools follow a regular grid. The grid has three resources, which match the three kinds of history: orders, carts and returns. Each resource has the same four tool types, which are breakdown, date-breakdown, search and stats. A tool name consists of the resource in the plural, a hyphen, and the tool type.

For orders, this rule produces `orders-breakdown`, `orders-date-breakdown`, `orders-search` and `orders-stats`. Carts have `carts-breakdown`, `carts-date-breakdown`, `carts-search` and `carts-stats`. Returns complete the grid with `returns-breakdown`, `returns-date-breakdown`, `returns-search` and `returns-stats`.

Three resources multiplied by four types gives twelve tools, and the grid has no gaps. A reader who knows the three resources and the four types can reconstruct all twelve names. For example, combining the returns resource with the date-breakdown type gives `returns-date-breakdown`, and combining carts with stats gives `carts-stats`. The other twelve tools in the listing sit outside this grid and do not use the four type suffixes.